**Q: Setting up a Git worktree for every parallel task sounds like a chore, and my `.venv` isn't in Git anyway. Can Claude Code do the setup for me?**

Yes, you can delegate it to Claude Code with a prompt. Ask for three things: create the worktree (a full project copy in its own directory) in a specific folder, symlink dependencies that Git doesn't track, and launch a new VS Code instance in that directory. For example:

```
Create a Git worktree named feature_a in the .trees folder.
Stop if it already exists.
Symlink .venv into the worktree.
Launch VS Code in that directory with the "code" command.
```

The symlink step covers your untracked `.venv`. You then run a separate Claude Code instance in the new window.